The infrastructure lead at a freight-tracking company has a Google Cloud KMS key with several labels already on it. She needs to tag it for Anthropic and worries that an update will wipe the others.

Customer-managed encryption keys (CMEK), which protect Claude data with the customer's own key, require an organization label on the Cloud KMS key. This gcloud CLI command adds it and keeps existing labels:

```bash
gcloud kms keys update <your-key-name> \
  --project=<your-project-id> \
  --location=<region> \
  --keyring=<your-keyring-name> \
  --update-labels=anthropic-org-<ORGANIZATION_UUID>=true
```

Replace `<ORGANIZATION_UUID>` with the Anthropic organization ID in lowercase, without the `org_` prefix. The four remaining values can be read from the key's full resource name, which has this format:

```text
projects/<your-project-id>/locations/<region>/keyRings/<your-keyring-name>/cryptoKeys/<your-key-name>
```

Once the key is labeled, she grants Anthropic's service account access to it.